Loading a certificate authority (CA) into the `tunnel-ca` Secret of a Claude Enterprise MCP tunnel leaves its key in your working directory, so the "Your own CA" option ends with cleanup. What you do depends on where the CA came from. A reused CA's working copy gets deleted, while a freshly generated key goes from its creation directory into your secrets manager. The file in both cases is `ca.key`.